**Does resending a summary get charged as another compaction?**

No compaction charge is added when a later request carries a summary block that Claude already produced. The compaction cost arises on the summarization call itself, which your application triggers with the `compaction` parameter. That call also uses up rate limit as an ordinary request does. An agent that compacts once and continues for twenty turns therefore has one summarization call to account for. With on-demand compaction in the Claude API (beta, header `compact-2026-09-04`), that call's usage is listed under `usage.iterations` as the `compaction` entry.